Clinical Trial Forecast, Anthropic's five-phase Claude Science skill, can end after its Model phase and skip the report. The user adds one line under RUN SETTINGS in the request that starts the run:

```
Stop after phase: 4
```

With that line in place, the forecast is the value `pts_overall`, the probability of technical success, found in `outputs/work/project/sim/results.json` in the run folder.